Claude Whiteboards has different default settings on Team and Enterprise plans in the beta that Anthropic announced on November 10, 2026. On Team plans, the shared brainstorming board is on by default. On Enterprise plans, it is off, and it stays off until an admin turns it on in Organization settings > Artifacts.